Upgrading a classic project (the claude.ai chat and Cowork kind, without threads) to the public beta Claude Code Projects archives the original, but the member can get it back. Content added to the new project since the upgrade won't appear in the original, and the new project continues to exist. To bring the original back, open its page and use **Restore**.